**Q: New to Claude Code here. I'd like to try fast mode for just the task I'm on right now, without it applying beyond this session. Possible?**

Yes. Type `/fast` to open the fast mode dialog, then press `s`. Claude Code 2.1.359, released January 5, 2027, added that key, and it turns fast mode on or off for this session only.

It works in both directions. With fast mode off, `s` turns it on for the current session. With fast mode on, `s` turns it off for the current session. If the `/fast` dialog doesn't offer `s`, run `claude --version` and check that you have 2.1.359 or later.